"Other Key Assumptions" is the third part of Projection Assumptions in the initiating-coverage skill's report, from Anthropic's anthropics/financial-services repository. It covers gross margin evolution with specific drivers and a bridge, and operating expenses, meaning R&D (research and development), S&M (sales and marketing) and G&A (general and administrative) as a percentage of revenue. Working capital is stated in specific days for DSO, DIO and DPO (days sales, inventory and payables outstanding). CapEx, or capital expenditure, appears as a percentage of sales with justification, and tax rate assumptions complete the list.